Olu maintains a nightly data pipeline and cares only about the limits on batch work in his workspace. His script downloads all of the workspace's limit entries and throws most of them away with a local filter.

The Claude API can do that filtering for him. The List Workspace Rate Limits endpoint takes an optional `group_type` query parameter that filters entries by group type. It accepts six values: `"batch"`, `"files"`, `"model_group"`, `"skills"`, `"token_count"` and `"web_search"`. Olu passes `batch`:

```bash
curl "https://api.anthropic.com/v1/organizations/workspaces/$WORKSPACE_ID/rate_limits?group_type=batch" \
    -H 'anthropic-version: 2026-10-21' \
    -H "Authorization: Bearer $ANTHROPIC_API_KEY"
```

The endpoint returns by default only groups that have a workspace-level override. If Olu's workspace has none for batch, he adds `include_inherited=true` to see the values that it inherits from the organization.